# Leaving the `files-api-2025-04-14` Header Behind: A TypeScript Migration Checklist

Older TypeScript code that stores files for Claude's Messages API may still send the beta header `files-api-2025-04-14`. The Files API is now out of beta, and current code calls `client.files` without any beta header. These checks cover the move.

**1. Confirm the platform.** Neither Amazon Bedrock nor Google Vertex AI offers the Files API, so leaving beta does not make it usable there.

**2. Raise the SDK version.** The header-free `client.files` interface needs `@anthropic-ai/sdk` 0.119.0 or later.

**3. Rewrite the upload.** The `toFile` helper, imported alongside the client, wraps a file stream and accepts its media type:

```typescript
import Anthropic, { toFile } from "@anthropic-ai/sdk";
import fs from "fs";

const client = new Anthropic();

const handbook = await client.files.upload({
  file: await toFile(fs.createReadStream("handbook.pdf"), undefined, {
    type: "application/pdf",
  }),
});

console.log(handbook.id, handbook.size_bytes);
```

The result carries the file's ID in `id` and its size in `size_bytes`.

**4. Revisit code that reads `expires_at`.** This field reports when a file expires, and its behavior depends on the header:

- Through `client.files` with no beta header, a file that has no expiry reports `expires_at` as `null`.
- On requests that send `files-api-2025-04-14`, the field comes back only when an expiry was set.

Logic that detected a non-expiring file by the absence of the field has to test for `null` after the migration:

```typescript
if (handbook.expires_at === null) {
  console.log(`${handbook.id} has no expiry`);
}
```